`extra_usage_spend_limit_increase_request_approved` is the Claude Compliance API activity type for an approved request to raise a usage credit spend limit. Its optional fields include `amount`, the approved limit in minor units such as cents, and `requester_user_id`, the tagged ID of the member who asked (e.g. "user_01HX..."). It can also carry `spend_limit_id`, the member's spend limit that the approval created or updated, and `spend_limit_increase_request_id`, the tagged ID of the approved request. Any of these four may be null.